# The `anthropic_effective_spend_limits` data source

The Anthropic Terraform provider, installed from the address `anthropics/anthropic` and released as a public beta, includes a data source named `anthropic_effective_spend_limits`. It reports the spend limits that are in effect for the members of an organization, together with what those members have spent. The results come back as rows in a read-only list called `items`.

## Inputs

All three arguments are optional. `max_items` is a Number, while `period` and `user_ids` are each a List of String. `max_items` caps how many items are fetched; when it is left unset or set to 0, every item is fetched.

## Outputs

Every row in `items` carries nine read-only attributes:

- `actor`
- `amount`
- `auto_raise`
- `currency`
- `period`
- `period_to_date_spend`
- `scope`
- `source`
- `spend_limit_id`

A row's `period` names the period for which its effective limit and its spend are reported. The available values are "daily", "monthly" and "weekly".

Some of these attributes are nested structures that take one of several variants. `actor` holds either a `scoped_api_key_actor`, which has a `scoped_api_key_id`, or a `user_actor`, which has `deleted`, `email_address`, `name` and the user's tagged ID in `user_id`. `scope` has seven read-only variants: `organization`, `organization_service`, `rbac_group`, `seat_tier`, `usage_tier`, `user` and `workspace`.